A night-shift lead keeps her device in dark mode and asks the plant's web technician how Claude for Manufacturing pages handle it. The technician finds the same dark colors written out twice and wonders why.

The plugin's artifact style supplies its dark palette in two places. One sits under a media query for a dark color preference, with a selector that skips pages marked `data-theme="light"`. The other applies when the root element is marked `data-theme="dark"`. Shortened to three tokens, they look like this:

```css
@media (prefers-color-scheme: dark) {
  :root:not([data-theme="light"]) {
    --ink: #E8EAEC;
    --paper: #15181B;
    --accent: #6BA8D4;
  }
}

:root[data-theme="dark"] {
  --ink: #E8EAEC;
  --paper: #15181B;
  --accent: #6BA8D4;
}
```

Both blocks hold the same values. `--ink` is primary text, `--paper` is the page background and `--accent` is the primary accent.